**Q: I work in operations and have never touched git. If my company follows Anthropic's AI-native SDLC playbook, I'll have to learn it to submit an intent.md, won't I?**

A: You won't need to use git directly. The playbook treats the intent home, meaning the shared, version-controlled place where intent.md proto-specs are stored, as a one-time setup task for the platform or engineering team. A technical team member stands it up and decides who can write to it, since many contributors will come from across the organization. After the repository exists, a connector to the version-control system (GitHub, for example) lets Claude commit markdown files on your behalf from claude.ai or Cowork.